**`user.tool_result` and `agent.tool_result` in Bedrock thread events**

`user.tool_result` and `agent.tool_result` are two event types that List Session Thread Events, the beta Claude Managed Agents endpoint on Amazon Bedrock, can return. Either one can carry the result of a built-in tool call. Code that reads the response of `GET /anthropic/v1/sessions/{session_id}/threads/{thread_id}/events` has to handle both types, because neither is guaranteed to be the one used for a given built-in tool result.